Every few days, Deshawn's research agent runs long enough that its conversation history becomes huge, and he has written code that cuts older turns and drops attached documents before each call so that the request stays small enough to send. He wonders whether all that pruning is still needed.

It may be needed less often. Requests to the Messages API and the Token Counting API can now be up to 128 MB on the native Claude API, where the limit used to be 32 MB. According to Anthropic, long agent conversations and requests with many images or documents are therefore less likely to need trimming first. The wording is "less likely", and a ceiling still exists: a request over 128 MB fails with a 413 request_too_large error. Deshawn can raise the size at which his pruning starts, while keeping it for histories that would go past 128 MB.